# Troubleshooting: a "Claude Code notice" about the sandbox in a Claude Desktop Code session

**Symptom.** A local Code session on a macOS or Linux device displays a **Claude Code notice**. Claude Desktop 18.19841.1 and later shows it when the sandbox, which limits shell commands, is on but fails to start.

**Effect.** Shell commands run without the sandbox's limits, and no event reaches the administrator's collector.

**Fix.** Read how the notice ends.

- If it ends with `Cause:`, correct that cause on the device. For missing Linux packages, install `bubblewrap` alone, confirm that it starts for a non-root user who runs sessions, and only then add `socat`.
- If there is no `Cause:`, ask the user to open a new session. Should the notice return, ask for the error from the failed command above it.

**What still applies meanwhile.** If `blockReadsOutsideWorkingDirectories` is set, a shell command needs approval when Claude Code recognizes it as reading outside the working directories (the session's folder plus any allowed roots) or can't analyze its command line. Claude Code asks the user, even in bypass permissions mode. The exception is Auto mode with the Claude API as provider: from Claude Desktop 19.39161.0, the safety classifier can approve without asking, and it can do so in Plan mode too. Turn off Auto mode to have Claude Code ask.

Approval has a gap. Claude Code can't see what a running program reads, so `python3 report.py` can read outside the working directories unprompted when the permission mode or rules allow the command.

**No notice is not proof of a sandbox.** Commands can run unsandboxed without it, for example on Windows. It is also absent where every shell command fails because `bubblewrap` can't start.